`<database>_restored` is the temporary second database used to test a backup of self-hosted Claude Managed Agents. The test has three parts: create that database, load the backup into it, and delete it. A load that finishes without an error means the backup passes. The live deployment continues running the whole time. No server may be started on `<database>_restored`, since it would rerun the backup's unfinished turns and call your inference provider and MCP servers.